# Pre-release checklist for Claude Code skills that ship hooks

A skill can declare hooks in its frontmatter, in the same format that settings files use:

```yaml
---
name: secure-operations
description: Perform operations with security checks
hooks:
  PreToolUse:
    - matcher: "Bash"
      hooks:
        - type: command
          command: '"${CLAUDE_PROJECT_DIR}"/scripts/security-check.sh'
---
```

**Will users be under a plugin-only lock?** Where an administrator locks hooks with the `strictPluginOnlyCustomization` managed setting, package the skill in a plugin, because plugin skills keep their frontmatter hooks. List the plugin in a marketplace and install it from there. A refusal reading `is blocked by enterprise policy` means the administrator has to allow that marketplace.

**Is the hook budget shared?** From Claude Code v2.1.304 on, skills from one source share a per-session ceiling of 1,024 hooks and 16,384 matcher characters. The project, the personal skills folder, and each plugin are counted separately. Several hooks under one matcher make that matcher count once for each hook.

**Can you trim it?** A skill past the limit is fixed by declaring fewer hooks or shorter matchers, in that skill or in others from its source, and then starting a new session. Users who can't edit the skills must ask the author. Meanwhile they start a new session and invoke the skill they need ahead of any other from that source.

**Does a script touch the terminal?** Command hooks on macOS and Linux have no controlling terminal, so neither the script nor its children can open `/dev/tty` or send escape sequences directly to the interface. Return `terminalSequence` for a desktop notification, window title, or bell. Return `systemMessage` for a message to the user, noting that some events discard it or deliver it elsewhere.